**Decision Guide: ads-report or campaign-analyst in Hermoso Ads Reporting**

A marketer using Hermoso Ads Reporting, a plugin for Claude that Hermoso AI makes and lists in the Claude marketplace, has two components that work with paid advertising data. Choosing between them depends on the question being asked.

*Is the goal to see performance across platforms in one place?* That is the role of ads-report. It pulls one performance report with Hermoso across the user's own connected ad accounts, and its coverage spans Meta, Google Ads, LinkedIn, TikTok, Microsoft Advertising, Reddit, Pinterest, X and ChatGPT Ads.

*Is the goal to decide what to do with the campaigns?* That points to campaign-analyst. Reading a paid-ads account like an analyst, it takes campaign results from the last 14 days in the user's connected ad accounts and turns them into what to scale, what to pause, what to fix and what to test.

*What applies in either case?* Two conditions hold for the whole plugin. A Hermoso account is required, and it is free to start. The plugin is also read-only: it reads performance data and shows what to scale, pause or fix.

The plugin's wider purpose, according to its listing, is to put ad reports and website analytics into one answer.